A fitness coaching app for iOS gives free members five Claude chats a day and paying members more. The developer assumed that the credential on each phone would tell him which member was chatting, so that the allowance could be tied to it.

It will not. The app authenticates to the Claude API with App Attest, in which each installation proves that it is a genuine build and receives a short-lived access token. Those tokens contain no end-user identity. App Attest establishes which app is calling, and it says nothing about the person holding the device.

Per-user logic therefore belongs in the app. The developer's own code has to work out who is signed in, which plan that member has and how many chats remain, and then decide whether to send the request to Claude.